Three actions, one state report, and a shutdown method make up Anthropic's small example of a custom browser driver for Claude. The actions open a page, capture the tab, and click (`navigate`, `screenshot`, `left_click`), and `close` ends the session. The state report is required of all drivers. Each method delegates to a backend object that you write yourself around Playwright or a similar automation library. To build the same thing, subclass `BetaAbstractBrowserToolset20260801`, the beta base class offered by both the Python SDK and the TypeScript SDK.